**Can Claude kick off OCR or threading in Epiq Discover, or do the heavy processing jobs stay out of reach?**

Heavy document jobs are among the capabilities of the Epiq Discover tools in the Claude marketplace. The jobs named are OCR, imaging, exports, and near-duplicate detection with threading (written as "near-dupe + threading"). Long-running operations on the eDiscovery platform return a job handle, which is polled with `get_jobs`, and a finished job carries a `downloadHandle` for its output. As with every call through these tools, the request runs as the authenticated user, and results are scoped to that user's permissions.